Two teams are merging under engineering director Sam Whitlock. One plans its work in Linear, the other in Basecamp, and Sam wants to learn which of these the productivity plugin in anthropics/knowledge-work-plugins already comes with.

Both belong to the plugin's project tracker category, whose placeholder in plugin files is `~~project tracker`. The included servers for this category are Asana, Linear, Atlassian (Jira/Confluence), monday.com and ClickUp. Listed separately as other options are Shortcut, Basecamp and Wrike. So the Linear team's tool has an included server, while the Basecamp team's tool is named as an option without being included. That second team is not shut out: any MCP server in the category works, and `~~project tracker` stands for whichever tracker the user connects.